**Our Claude IP allowlist is switched off, so whatever is in the list is harmless for now. Can we just flip it on next week?**

Review the list first. While the allowlist is off, someone with a stolen credential can change the list from any address through the Claude Admin API's IP allowlist endpoints (beta, header `admin-ip-allowlist-2026-10-22`). Whatever they saved applies as soon as someone turns the allowlist on in settings. You can print the stored ranges with the Python SDK, which sends the beta header for you:

```python
client = anthropic.Anthropic()

allowlist = client.beta.organization.ip_allowlist.retrieve()

print(f"ranges: {', '.join(allowlist.ip_ranges)}")
```

Confirm that every range is one you expect before an admin or owner turns the allowlist on.